Early termination, conditional tool selection and data filtering are three advanced patterns of programmatic tool calling, the Claude API feature in which Claude writes code that calls tools in a code execution container. It requires `code_execution_20260120` or later and a supported model such as `claude-opus-5-6`. With early termination, the code stops once success criteria are met. With conditional tool selection, an earlier result decides which tool runs next. With data filtering, the code prints only the relevant part of a tool's output.